**Q: Where does `/regulatory-legal:comments` get its data?**

From two files in the configuration directory of the regulatory-legal plugin, part of Anthropic's claude-for-legal repository:

```
~/.claude/plugins/config/claude-for-legal/regulatory-legal/comment-tracker.yaml
~/.claude/plugins/config/claude-for-legal/regulatory-legal/CLAUDE.md
```

The first, `comment-tracker.yaml`, supplies every tracked NPRM (notice of proposed rulemaking) along with its status. The second, `CLAUDE.md`, supplies the default comment decision owner, the person assigned by default to the question of whether to comment. The `comments` skill loads both as its context when it reviews open comment periods, tracks deadlines or logs a decision.